**Q: I want a writer and a critic to go back and forth in Claude Managed Agents, but not forever. Can a workflow cap the rounds?**

Yes. A workflow, in the dynamic workflows beta, is a program that the session's agent writes to run other agents. Within a phase (a named stage of the run), that program can repeat work, and it can pick its next step based on what an agent returned.

Those two abilities give you the loop you describe. The program has the draft revised, looks at the review result, and finishes the loop when either the review passes or a set number of rounds has been used up.